**Q: Subject, audience, scope for the MCP tunnel Helm chart's federation rule. Exact strings?**

For release name `mcp-tunnel` in namespace `mcp-tunnel`:

| Field | Value |
| --- | --- |
| Subject | `system:serviceaccount:mcp-tunnel:mcp-tunnel-setup` |
| Audience | `api.anthropic.com` |
| Scope | `workspace:manage_tunnels` |

The subject identifies the ServiceAccount that the chart's setup component runs under in the release namespace, and the audience is the chart's default, with no scheme. The ServiceAccount name follows Helm's `fullname` convention, so with any other release name, confirm it before creating the Workload Identity Federation rule:

```bash
helm template <release> ... | grep -A2 'kind: ServiceAccount'
```

These values apply to programmatic-access installs of MCP tunnels on Claude Platform, a research preview.